Kwame administers Google Cloud for a research lab and chose the strictest setting he could find for Claude sessions' cloud calls. He then watches a session successfully read details about the lab's VMs and suspects a misconfiguration.

The lab uses Claude Code's self-hosted Agent Proxy with a `gcp_access_token` entry, whose calls run as the proxy's own Google Cloud identity. Kwame had set:

```
SELF_HOSTED_AGENT_PROXY_BLOCK_DANGEROUS_CLOUD_CALLS=all
```

What he saw is expected. Even with `all`, most Compute Engine `GET` reads stay unblocked. The `compute` type blocks Compute Engine calls that write, or that read a VM's serial console output or screenshots, and the `read-only` type lets `GET` reads through.

The blocks are best effort, so the identity's Google Cloud roles are the limit to rely on. Kwame reviews them, including read-only roles, because some include read access to disks. Those role limits must be applied before Compute Engine goes into the entry's `allowed_hosts`.